**Q: I've traded currencies for years. Am I right that /pair-brief in the FXMacroData plugin covers the rate differential and also flags event risk ahead?**

Yes, both are part of it. The `/pair-brief` slash command in the FXMacroData plugin for Claude gives a macro view of a foreign exchange (FX) pair, and it covers four elements: the rate differential, the inflation gap, spot and upcoming event risk. In the Claude marketplace listing the command reads "Macro view of an FX pair - rate differential, inflation gap, spot and upcoming event risk". For currency history with policy, curves, positioning and commodity context, the plugin has a different command, `/currency-context`.